Kwame maintains hundreds of equipment manuals for a manufacturing plant. To answer a technician's question with Claude, he hunts for the right pages by hand and copies them into his request. He wants software to find the relevant passages for him.

That task is the subject of the "Retrieval Augmented Generation" (RAG) module in the Claude Academy course "Claude with Google Cloud's Vertex AI". The module introduces RAG, then covers text chunking strategies and text embeddings. Two lessons, "The full RAG flow" and "Implementing the RAG flow", treat the whole process and how to build it. The remaining lessons cover BM25 lexical search, a multi-index RAG pipeline, reranking results and contextual retrieval. Kwame can follow that order, starting with chunking strategies for his manuals. RAG is the fifth module, and it finishes with the "Quiz on Retrieval Augmented Generation".